Productivity gains of up to 10x are the headline figure in Anthropic's customer story about Classmethod. The gains came from AI-driven development with Claude Code, which the company used to address a chronic shortage of engineering labor. The figure is an upper bound ("up to 10x") reported for Classmethod, a cloud integrator in Japan.